# Recipe: a SPIRE identity token for a Claude API service on a bare-metal host

**Produces:** a continuously refreshed JWT-SVID file that a non-Kubernetes process uses for Workload Identity Federation with the Claude API. A JWT-SVID is a signed token from SPIRE that carries the workload's SPIFFE ID. The steps are the same on a virtual machine.

**Needs:** SPIRE Server, a SPIRE Agent on the host, and spiffe-helper.

**1. Pick a selector.** With no namespace or Kubernetes service account to match, the registration entry relies on host-level selectors. If the service runs as user ID 1000, use `unix:uid:1000`. The `unix:path` selector is also available, on one condition: the agent's unix workload attestor configuration must include `discover_workload_path = true`.

**2. Install the helper as a system service.** There is no sidecar container on a plain host. spiffe-helper runs as a system service beside the workload, and the two share a directory.

**3. Configure the helper.**

```text helper.conf
agent_address = "/run/spire/sockets/agent.sock"
cert_dir      = "/var/run/secrets/anthropic.com"

jwt_svids = [{
    jwt_audience       = "https://api.anthropic.com"
    jwt_svid_file_name = "token"
}]
```

`agent_address` locates the SPIRE Agent socket. The output path is `cert_dir` plus `jwt_svid_file_name`.

**4. Point the service at the result.** Set `ANTHROPIC_IDENTITY_TOKEN_FILE=/var/run/secrets/anthropic.com/token` in the service's environment.

**Variation: the discovery provider is far from the Server.** The OIDC Discovery Provider, which publishes the trust domain's signing keys, can connect to SPIRE Server's privileged API socket through a `server_api` block. If it runs on a node that cannot reach the Server, or it should not have Server API access, give it a `workload_api` block with `socket_path` and `trust_domain`. It then receives the bundle from a SPIRE Agent's Workload API.